**I ran `claude plugin install` in my setup script and expected a prompt for the API URL. All I got was a line saying `userConfig options not yet set`. Bug?**

That is the intended behavior. Claude Code's `claude plugin install` shell command doesn't prompt for `userConfig` values, the settings a plugin declares in its manifest, under any circumstances. It prints the `userConfig options not yet set` line whenever some options are still empty.

You have two ways to supply values from the shell. At install time, add one `--config KEY=VALUE` flag per option, where the key is the option name, such as `api_url`. After the install, pipe a JSON object holding the values to `claude plugin configure --values-stdin`.